`computer_toolset_20260801` is the toolset that computer use requires on Claude Sonnet 5.6. It takes the place of the `computer_20251124` tool, which Claude Sonnet 5.5 accepts on Amazon Bedrock. Sending `computer_20251124` to Claude Sonnet 5.6 returns a 400 error. Migration has two parts: switch the request to the toolset, and update the application's agent loop to match.